If the Claude API refuses a summary that it produced itself, look at the JSON being sent. Extra `citations: null` and `text: null` entries on the `compaction` block cause the rejection in on-demand compaction, a beta under the header `compact-2026-09-04`. In Python, use `client.beta.messages` to avoid this. When working through `client.messages` with hand-serialized blocks, convert them with `to_dict()` or `model_dump(exclude_none=True)`. The call that inserts those two nulls is a bare `model_dump()`.